`HTTPS_PROXY` is one of the environment variables of the sandbox network proxy, through which shell commands in Claude Code's Bash sandbox connect to the network. Most database drivers ignore these variables. Because the operating system blocks direct connections from sandboxed commands by default, such drivers fail to connect, and allowing the database's host doesn't prevent the failure.